# Worked Example: Planning a Report with the Anthropic Economic Index Plugin

An analyst wants to write a short report on how Claude is used around the world and at work. She finds the Anthropic Economic Index plugin in the Claude marketplace on claude.com and adds it to Claude. The plugin is read-only and exists to query the Anthropic Economic Index, the public dataset of Claude usage. Her outline has four parts, and together they draw on all nine of the plugin's tools.

**Part one: background.** To introduce the dataset and the global picture, she assigns `econ_index_get_dataset_overview` and `econ_index_get_global_usage`.

**Part two: places.** The country portion relies on `econ_index_list_countries` and `econ_index_get_usage_by_country`. For subregions, the matching tools are `econ_index_list_subregions` and `econ_index_get_usage_by_subregion`.

**Part three: regions side by side.** A comparison between regions calls for `econ_index_compare_regions`, which is the fifth of the plugin's geographic tools.

**Part four: work.** Here the report turns from geography to occupations and work tasks. The two tools for those subjects are `econ_index_get_occupation_usage` and `econ_index_list_top_work_tasks`.

**Checking the count.** Two tools serve the background, four cover countries and subregions, one compares regions, and two address occupations and tasks. Adding 2, 4, 1, and 2 gives nine, which is the plugin's full tool set. Five of the nine are geographic, making geography the largest group in her plan.